**Q: I assumed that everything my company sends through the Claude API ends up as training data anyway. Isn't that how it works?**

That assumption is mistaken. By default, Anthropic does not train its models on the data you generate with its commercial products, such as Claude for Work and the Claude API. If your organization does want to contribute, Anthropic offers a voluntary opt-in called the Development Partner Program. Joining it lets Anthropic use your organization's Claude Code sessions to improve its services, model training included. The choice belongs to the organization, and accounts on a zero data retention agreement are not eligible to join. Anthropic's Privacy Center explains more about its privacy commitments and how it handles your data.